**Glossary of risk detection results**

These terms describe what risk detection reports in self-hosted Claude Managed Agents after it checks agent sessions.

**Flagged session.** A session rated High risk or Medium risk. Both levels receive a flag.

**High risk.** The level that triggers email: where email is set up, the session is included in the message sent after a daily check.

**Medium risk.** The level that is flagged without any email.

**Finding.** One risky act in a session. It carries excerpts from the transcript and a type of risk, for example **Followed a prompt injection**.

**Recommended fix.** A suggested change attached to most findings, though not all, with a link to the page where you make it. Examples by location:

- *Agent:* turn off tools that the agent doesn't need, or change a tool's permission.
- *Vault:* move a secret into a vault, or replace it.
- *Memory store:* edit or remove a memory.

**Fix with Claude Code.** The area of a finding where **Open in** sends a prompt for the fix to Claude Code in the terminal or to Claude Desktop. The prompt asks for three things: confirm the finding, propose the smallest change, and wait for your approval. Two kinds of fix come without a prompt, namely those that change a memory and those that pause an agent.

**Dismiss session.** An action limited to the `admin` role that removes a session's flag for everyone in the workspace. The session is then left out of emails. The dismissal is irreversible, although a later review may flag the session again.